Ninety days, or 7,776,000 seconds, is the longest expiry that a Claude Files API upload can be given, and one hour, or 3,600 seconds, is the shortest. Any whole number of seconds in that range is allowed, and the clock starts at upload. The choice is final for that file, and expiry does not guarantee deletion. Go code on Claude API Go SDK 1.65.0 or later, calling `client.Files.Upload` without a beta header, makes the choice through the `ExpiresInSeconds` field of `anthropic.FileUploadParams`.

```go
ExpiresInSeconds: anthropic.Int(7776000), // the 90-day maximum
```